**Q: I always treated the `citations` array from the Claude API's web search tool as optional metadata for debugging. A reviewer says our help widget has to show it. Who's right?**

The reviewer is right if the widget shows Claude's output as returned. When you display web search API outputs directly to end users, citations to the original source must be included. Each `web_search_result_location` gives you the `url`, `title` and `cited_text` to build them from.

The guidance differs when you modify the output before display, which includes reprocessing it or combining it with your own material. In that case, display citations as appropriate based on consultation with your legal team. Check which of the two situations describes the widget.